**A colleague told me media files made by Claude's skills come back as plain files with no provenance info attached. True?**

Not on the Claude API. Supported image, video and audio files that Claude produces with the code execution tool carry signed C2PA Content Credentials when you download them through the Files API, and files created by skills are included in that.

Three conditions are worth keeping straight. The behavior is described for the Claude API. It covers supported media formats (image, video and audio), so don't assume it for every output type. It applies to files Claude generated, which are also the only files the Files API lets you download. The credential is signed, and Anthropic provides guidance on what it contains and how to verify it.